**Token files of further tools in the srt exclusion list**

Beyond the main key stores, the Windows (alpha) profile read grant of Anthropic Sandbox Runtime (srt) protects token files and directories of further tools, meaning it never grants them and denies them to the sandbox group. The list includes the GitHub Copilot and doctl directories, `.gem\credentials`, `.pgpass`, Composer's `auth.json`, `.databrickscfg`, `.boto`, `.s3cfg`, `.kaggle`, `.oci`, `.railway` and `.supabase`. Where a tool installs itself beside its token file, only the file is excluded, as with `.pulumi\credentials.json` and `.fly\config.yml`.